**Q: I came across something called Manufact in the Claude marketplace. What does it actually do?**

Manufact is a plugin in the Claude marketplace for deploying, monitoring and managing MCP servers and MCP Apps. Those servers and apps run in Manufact, which the plugin's listing describes as "the cloud built for MCP". The name therefore refers both to the plugin and to the cloud that the plugin works with. The listing's tagline is "Deploy and monitor MCP servers". Its tools include `deploy` and `list_deployments` for deployments, `list_servers` and `get_server` for servers, and `list_organizations` and `invite_org_member` for organizations.